**Zoom dashboard meeting scopes**

`dashboard:read:list_meetings`, `dashboard:read:meeting`, `dashboard:read:list_meeting_participants` and `dashboard:read:meeting_sharing` are granular OAuth scopes for the meeting endpoints of the Zoom dashboard, according to the scopes reference in the partner-built Zoom plugin (Anthropic's knowledge-work-plugins repository). In that order, they belong to List meetings, Get meeting details, List meeting participants and Get meeting sharing/recording details. The reference writes each one with a suffix, either `:admin` or `:master`, as in `dashboard:read:meeting_sharing:admin`.